The "unconfirmed" status on Claude Models on Google Cloud (Anthropic managed) marks a feature that has not been verified either way. Thinking block-binding controls are one example. To resolve the status, read the feature's documentation page and see whether it names this platform. If there is no such page, or the page doesn't mention the platform, the feature remains unconfirmed. Say so to whoever depends on the code, and test the feature before relying on it.